# Briefing: branches and releases in anthropic-sdk-python

**Subject.** Where pull requests go in the repository of the Anthropic Python SDK, and what release automation controls, according to the repository's CLAUDE.md.

**Default target.** A pull request targets the repository's default branch. In the public repository that branch is `main`. Elsewhere the name should not be assumed, and this command shows it:

```sh
gh repo view --json defaultBranchRef
```

**Exception for unreleased features.** An API feature that has not been released has a branch of its own, and hand-written work for the feature targets that branch instead of the default one. These branches get force-pushed, so contributors rebase with:

```sh
git rebase --onto <new-base> <old-base-sha>
```

**The `next` branch.** In the public repository, `next` is a release branch, and only automation writes to it. Release-please, the release automation, runs there and merges `next` into `main` at a release. CLAUDE.md tells contributors not to open a PR against `next`, and not to merge or push to it by hand.

**Files that release-please writes.** Three files are rewritten in each release PR: `src/anthropic/_version.py`, `.release-please-manifest.json` and `CHANGELOG.md`. A manual edit to any of them is overwritten or conflicts with release-please.

**Files that the code generator rewrites.** A similar caution covers `.stats.yml` and `.github/workflows`, which the SDK's code generator owns. The next codegen push rewrites them and a hand change tends to conflict, so CLAUDE.md says to avoid editing them.